A paralegal sends a design-software subscription through review, and the renewal terms turn out to match the team's playbook perfectly. He asks whether anyone still needs to note when the contract rolls over, since nothing was wrong with it.

The saas-msa-review skill in the commercial-legal plugin of Anthropic's claude-for-legal repository says yes. It tells Claude to extract and record the exact renewal date and the notice window of a SaaS agreement regardless of whether any item is flagged. Those two data points feed the renewal-tracker skill. An acceptable clause can still lock a company in if nobody notices the window, which the skill names as the most common way a SaaS deal goes wrong. A clean auto-renewal review therefore still produces a recorded date and a recorded notice window.